Wanting to create a token for Claude on the `bedrock-mantle` endpoint from a library, without opening the console, narrows the choice of token type. AWS's token generator libraries produce the short-term kind. The Amazon Bedrock console, by contrast, is a place to generate either kind, short-term or long-term. Both kinds are bearer tokens for Claude in Amazon Bedrock, the credential that AWS calls an Amazon Bedrock API key and that replaces request signing.